**Users stare at a spinner until Claude's whole reply is done**

*New to the Claude API. My chat page waits for the full response, then prints it all at once. Is there a better way?*

Stream the request. With streaming, the Claude API sends output as the model produces it, so your reader can begin at the first visible output and no longer has to wait for the last of it. That makes it a lever for user-facing requests, where a person is watching the screen.

Expect the gain to be mainly in how the wait feels. Check it by timing how long it takes until the user first sees something, and record time to first text and time to finish alongside.